**Q: I assumed Claude Opus 4.6 was strong enough at web development to produce good-looking interfaces unprompted. Mine work fine but look like every other AI-built site. What gives?**

Both observations fit. Claude Opus 4.5 and Claude Opus 4.6 can build complex, real-world web applications, and their frontend design is strong. Capability alone doesn't settle the look, though. Left without direction, models can fall back on generic patterns, and users have a name for the result: the "AI slop" aesthetic. If your request describes only features and says nothing about appearance, that default is a likely explanation for what you see. Add design guidance to your system prompt that asks for distinctive, creative front ends and tells the model to steer clear of that generic look.